**Reference card: fields on compaction requests and on the turns after them**

Background compaction summarizes old messages while a conversation continues, and keep-tail compaction leaves the most recent turns verbatim. The append-only way to do either is on-demand compaction, a beta (`compact-2026-09-04`) requested with this field:

```json
"compaction": {"type": "summarize"}
```

The form in which thinking in the kept turns stays valid is offered on the Claude API, Claude Platform on AWS, Google Cloud Vertex AI, Microsoft Foundry and Claude in Amazon Bedrock (`bedrock-mantle`), and the supported models differ by platform.

Two kinds of request are involved: the *compaction request*, which asks for the summary, and any request that *carries the block*, meaning that its history includes the returned `compaction` block.

| Field | Rule |
|---|---|
| `output_config.format` | Omit it from the compaction request, which is rejected otherwise |
| `stop_sequences` | Omit it from the compaction request, which is rejected otherwise |
| `tool_choice` of type `any` or `tool` | Omit it from the compaction request, which is rejected otherwise |
| `output_config.task_budget.remaining` | Never send it on the compaction request or on a request that carries the block; both return a 400 |
| `instructions` | Optional; takes the place of the server's summarization prompt in full |

The fourth row reaches furthest, because it keeps applying to ordinary turns for as long as they include the block.

Two details govern `instructions`. A blank value counts as absent, which leaves the server's prompt in force. A non-blank value removes that prompt altogether, so the custom wording is responsible for requesting a text-only reply with no tool call.